Before approving a new add-on for his team, an IT director wants a quick sense of its reach: how many separate operations does it expose, and which kinds of records do they touch? His team works in eSentire Atlas, and the add-on under review is atlasFindings, a plugin on the Claude marketplace.

The marketplace listing for atlasFindings names 19 tools, the individual operations the plugin provides. Judging by their names, they cover eight subjects: tickets (such as `create_ticket`), findings (`get_finding`), assets (`list_assets`), vulnerabilities (`get_vulnerability`), missing patches (`list_missing_patches`), signal data (`get_signal_data`), organizations (`get_organization_tree`) and child customers (`verify_child_customer`). Most names begin with `get` or `list`, while three begin with `create` or `update`: `create_ticket`, `update_ticket` and `update_finding`. That count and those names give the director the outline he needs for his review.